Tomás builds internal tooling for an agency that creates a separate workspace for each client project. He is writing a script that registers every project workspace, one after another, with the telemetry destination that collects their spans, and he wants to know whether the list can keep growing as projects pile up.

It cannot grow without bound. In the Claude API, a telemetry destination's workspace list holds at most 1,000 workspaces. His script uses the Add a Telemetry Destination Workspace endpoint, `POST /v1/organizations/telemetry_destinations/{destination_id}/workspaces/{workspace_id}`, which adds one workspace per call, and the list it fills is subject to that cap.

The ceiling of 1,000 concerns the entries on the list, which names covered workspaces under `include` and omitted ones under `exclude`. Tomás counts the workspaces he plans to list against that number before running the script.